Every Monday, Priya, who handles communications for a small natural history museum, has to tell her director how the museum's YouTube channel did day by day and which videos performed best.

The Windsor.ai for YouTube & Video plugin, a read-only plugin made by Windsor.ai and listed in the Claude marketplace, supplies those figures inside Claude. Its daily channel metrics are views, watch time, average view duration, likes, comments, shares, and subscribers gained and lost. Because gains and losses are both reported, Priya can tell the director how many people left as well as how many joined.

For the "which did best" question, the plugin ranks top videos by views, by watch time or by engagement. Priya can choose the measure her director cares about, for example watch time for the long exhibit tours.